**Q: The permission set is created and assigned. What should I write down from AWS before configuring devices for Claude Desktop on 3P with Amazon Bedrock?**

A: Go to the IAM Identity Center **Settings** page and note four values:

- **AWS access portal URL**, which has the form `https://d-xxxxxxxxxx.awsapps.com/start` or uses your custom subdomain.
- **Identity Center region**, the region where Identity Center is enabled.
- **AWS account ID**, the 12-digit ID of the AWS account that you assigned the permission set to.
- **Permission set name**, the name you gave the permission set.

Check the region rather than copying it from your Amazon Bedrock settings. The Identity Center region may differ from your Amazon Bedrock region, which is the one set as `inferenceBedrockRegion`.